An integration that Rafael supports at a logistics firm talks to several Model Context Protocol (MCP) servers. It reads tool lists from the newest ones without trouble, yet it throws a parsing error on an older vendor server whose reply lacks one field.

That field is `resultType` in `ListToolsResult`, the result of `tools/list`. It indicates the type of the result so that the client can determine how to parse it. Servers implementing protocol version 2026-07-28 MUST include it, as in `"resultType": "complete"`.

Earlier protocol versions do not include the field, and MCP covers that case for backward compatibility: a client receiving a result from such a server MUST treat the absent `resultType` as `"complete"`. Rafael's fix is to default to that value instead of failing. Any 2026-07-28 server his own team writes still has to send the field.